**Briefing: Seametric Mobile Analytics**

Seametric Mobile Analytics is a plugin listed in the Claude marketplace on claude.com. Its purpose, as the listing states it, is to let a user ask Claude about the user's own mobile apps and games. The listing names eight services, and each is paired with a particular kind of data.

Four of the services describe how an app itself is doing:

- Firebase/GA4 is the service named for users and revenue.
- AdMob is the service named for ad earnings.
- RevenueCat is the service named for subscriptions.
- Google Play is the service named for crash rates.

The other four are advertising platforms, and for these the plugin covers ad spend. They are Google Ads, Meta, TikTok and Snapchat. Advertising therefore appears on both sides of the ledger: AdMob figures are money earned from ads, while the Google Ads, Meta, TikTok and Snapchat figures are money spent on them.

One condition applies to all of this coverage. The plugin is read-only, which means that it reports on data and does not modify the things the data describes. The listing's wording is: "Read-only: Seametric never changes campaigns, budgets, apps or store listings." A user can ask Claude about spend on Meta or crash rates on Google Play through Seametric, but the plugin will not alter the Meta campaign, its budget, the app or the app's store listing.